A tunnel with 3 valid connect tokens and 17 expired, unrevoked ones is already full. On a Claude Enterprise MCP tunnel, expired tokens go on counting, and only revoking a token removes it from the total. Setup tokens are tallied by the same rule in a count of their own. The ceilings that this rule feeds are the tunnel's token maximums: 20 connect tokens and 20 setup tokens.